An engineering manager at a fitness studio chain is scoping a project that puts Zoom classes inside both a browser page and a phone app. Before his team leans on Claude for planning, he wants to know which of their open questions one workflow can address.

The `/build-zoom-meeting-app` skill in the partner-built Zoom plugin for Claude (repository anthropics/knowledge-work-plugins) lists five areas that it covers:

1. Meeting SDK selection and platform routing
2. Join/auth implementation planning
3. Meeting creation plus join flow design
4. Web versus native platform considerations
5. Meeting SDK versus Video SDK boundary decisions

His browser-or-phone question belongs to the fourth area. How members authenticate and enter a class belongs to the second, and how a class gets created and then joined belongs to the third. The first and fifth deal with picking among Zoom's SDKs, the Meeting SDK and the Video SDK.